**I got "The check didn't pass" while connecting a gateway in Claude Tag. That means my gateway rejected the good token, right? And do I have a half-registered gateway to clean up?**

Not necessarily, and for a new address, no. The **Connect a gateway** dialog in Claude Tag's Federated agent access shows "The check didn't pass" for every failed connection check. The check makes two test requests: your gateway has to reject a token whose subject isn't your organization and accept a token for your **Control subject**. The message doesn't say which of the two failed, and it also appears when Claude couldn't reach the gateway at all.

If the address you entered was new, nothing was registered. Fix the gateway, then run the check again.